# Three versions of one brief: the deal-team-summary tiers compared

The `deal-team-summary` skill in the corporate-legal plugin (Anthropic's anthropics/claude-for-legal repository) writes M&A diligence briefs in three default tiers. Findings are rated red, yellow or green, and each tier builds on the one before it. If the reader's tier is unclear, the skill has Claude ask.

| | Board / exec sponsor | Deal lead | Working team |
|---|---|---|---|
| Receives | Top 3-5 material issues, price/structure impact, decision items | All reds, all yellows, progress, decision items, next steps | Everything |
| Omits | Category detail, green findings, process | Green finding detail | Nothing |

**Exec tier.** The brief gives a status of On track, Issues identified or Material findings, and the percentage of the VDR (virtual data room) reviewed. At most 3-5 material findings follow, one paragraph each, covering what the finding is, why it matters to the deal and what is being done. Decisions needed, such as a price adjustment, indemnity ask or walk-away trigger, list who decides and by when. A "Since last brief" section comes after them.

**Deal-lead tier.** To the exec content it adds red and yellow one-liners linked to full findings, a per-category progress table, gaps and follow-ups, and "Next 72 hours".

**Working-team tier.** The structure is the same, but every finding appears as its full house-format block.

All three start from the same opening: a work-product header, then a notice that the brief aggregates privileged diligence findings and inherits their privilege and confidentiality status. Sharing it beyond the privilege circle, including with broader business teams, can waive privilege, so the distribution list should be confirmed before sending.